**Q: What makes scan-plugins refuse to review a plugin?**

The scan-plugins action in anthropics/claude-plugins-community does not send a plugin for Claude review if it has any of these: a file that isn't text (apart from zip archives of at most 4 KB, images, fonts and documents), a submodule, a Git LFS file or other git filter, a symlink that doesn't lead straight to one of the plugin's own files, or names that differ only in case. Size limits apply too. Large plugins are sent in parts of at most 1 MB, and a plugin is skipped if one file has too much text for a part, if it needs more than 40 parts, or if it has over 5,000 files. A skipped entry is listed as "not assessed".